Replying, launching further scripts and going back to waiting are the moves open to a Claude Managed Agents agent after something ends its wait. That something may be an incoming message, output from a script (the short code through which the agent calls tools), or the end of a script. A script therefore doesn't have to finish before the agent acts again. This cycle is how async tools, a beta feature on select models, keep a session moving.